### Looking for separate "approve" and "submit result" methods

**Question:** TypeScript SDK, Claude Managed Agents. Which method approves a tool call, and which one submits a custom tool's output?

**Answer:** One method carries both: `client.beta.sessions.events.send`. Pass the session ID first, then an object with an `events` array. The event's `type` says what you are sending. A `user.tool_confirmation` allows or denies a paused call, and a `user.custom_tool_result` delivers output. Here `event` is the `agent.custom_tool_use` event being answered:

```typescript
await client.beta.sessions.events.send(session.id, {
  events: [{ type: "user.tool_confirmation", tool_use_id: event.id, result: "allow" }],
});

await client.beta.sessions.events.send(session.id, {
  events: [{
    type: "user.custom_tool_result",
    custom_tool_use_id: event.id,
    content: [{ type: "text", text: "All 42 tests passed." }],
  }],
});
```

The second argument is the wrapping object `{ events: [...] }`, even for a single event.